**`claude mcp`**

`claude mcp` is the Claude Code CLI command for configuring Model Context Protocol (MCP) servers. Several more specific commands sit under it: `claude mcp login <name>` runs a configured server's OAuth flow, `claude mcp logout <name>` clears a server's stored OAuth credentials, and `claude mcp add --web <name> <url>` adds a remote server to a claude.ai account as a connector (v2.1.330 or later, and v2.1.332 or later on Team and Enterprise plans).